An observatory's scheduling agent has been uploading its entire history on every turn since a telescope exposure overlapped with a conversation summary. The exposure is done now, and the developer asks whether small requests can resume immediately.

Not yet. The agent had been on a Claude Messages API message thread (beta, header `message-threads-2026-08-12`) sending the `compact_20260112` edit, in the one form that compaction at a token threshold allows on a thread. It left the thread because an async tool call was running at a `compaction` block. The signal to return is a later `compaction` block that meets two conditions: it has a summary, and no call is running at it. Until such a block arrives, requests go without `thread` and still send the edit.

Once it does arrive, open the next thread with `"thread": {"type": "create"}`, starting from that later block alone.